**Beginner question: can `ant` print YAML, or give me something I can browse interactively?**

Both. The Anthropic CLI chooses its output with the global `--format` flag, which takes seven values: `auto`, `json`, `jsonl`, `yaml`, `pretty`, `raw` and `explore`. The default is `auto`, which gives indented JSON, and `explore` is the interactive TUI (terminal user interface).

```sh
ant beta:agents retrieve --agent-id agent_01... --format yaml
ant models list --format explore
```

At a terminal with no `--format`, list and retrieve commands (and `stream` before `ant` 2.17.0) open `explore` on their own. For lists and streams read by a script, pick `jsonl`, since their `yaml` form changes to one YAML list in `ant` 2.17.0.